Specialized guidance does not have to be squeezed into the main instruction file of an Agent Skill on Claude Platform. An author whose `SKILL.md` covers the common cases can move a form-filling guide and a detailed API reference into separate Markdown files in the same directory, named for example `FORMS.md` and `REFERENCE.md`. When the goal is flexible guidance for Claude, including specialized workflows, the fitting content type is instructions, and these additional Markdown files are examples of it.